**Q: Quickest way to confirm my S256 hashing is right in Node?**

Hash a fixed test verifier and compare the result with its known challenge. In PKCE (Proof Key for Code Exchange), S256 is the method in which the code challenge is a SHA256 hash of the code verifier. The Zoom plugin's PKCE guide computes it with Node's `crypto` module, digests it as `base64url`, and checks for equality with the expected challenge. The final line should print `true`:

```javascript
const crypto = require('crypto');

const verifier = "dBjftJeZ4CVP-mB92K27uhbUJU1p1r_wW1gFWFOEjXk";
const expected_challenge = "E9Melhoa2OwvFrEMTJguCHaoeK1t8URWbuGJSstw-cM";

const computed_challenge = crypto
  .createHash('sha256')
  .update(verifier)
  .digest('base64url');

console.log(computed_challenge === expected_challenge); // Should be true
```